**Extracting a markdown body that contains `---` lines**

The body of a `.claude/plugin-name.local.md` file may include `---` lines beyond the two that fence the frontmatter. To get the body in that situation, the plugin-dev plugin-settings reference for Claude Code plugins recommends `awk`, and it marks a `sed` range command as bad because that command counts on exactly two markers:

```bash
# BAD: Assumes exactly 2 --- markers
sed -n '/^---$/,/^---$/{ /^---$/d; p; }'

# GOOD: Handles --- in body
awk '/^---$/{i++; next} i>=2'  # For body
```

Relying on the two-marker assumption is the anti-pattern the reference calls Ignoring Edge Cases.